After porous castings from a vendor reached assembly, a quality manager has the cause established and a person standing behind the finding. His general manager now asks where the fix gets written down, and whether it goes beyond this one batch.

In the `supplier-escape-to-alternate-source` chain of the Claude for Manufacturing plugin, that is step 3, where corrective action is recorded. The record takes the form of the 8D, and its D7 entry addresses the system-level change, which answers the general manager's second question. Step 3 comes after `root-cause-capa` has established root cause against the supplier and after Gate 1, which gives the supplier-caused determination a named human owner. It comes before step 4, where `supplier-quote-request` builds the request for quotation for an alternate source. The 8D goes to Quality, along with the nonconformance report and the containment plan.